The `claude-md-improver` skill in Anthropic's CLAUDE.md Management Plugin is invoked by asking for it in natural language. The plugin's README gives two sample requests:

```
"audit my CLAUDE.md files"
"check if my CLAUDE.md is up to date"
```

The skill audits CLAUDE.md files against the current codebase state. In the README's example screenshot, its output shows quality scores and recommended updates.